Picture a Monday where half the requests from a payroll-question assistant for small businesses start getting refused, right after an admin changed one workspace setting. The workspace held both client traffic and the marketing team's copy experiments, and nobody had registered the clients beforehand.

The setting was Enterprise Frontier Safeguards (EFS). Once EFS is on in a workspace, Anthropic can refuse requests that lack an approved user profile ID. For an existing Claude Platform workspace that already carries traffic, the preparation comes before the switch:

1. Get the user profiles of the workspace's customers approved.
2. Send those profile IDs with their traffic.
3. Move any other traffic, such as the marketing experiments, out of the workspace.

It also pays to read what turning on EFS changes and when Access Transparency turns on, since requests sent soon after it turns on can stay uncovered for as long as they're kept.